**Q: What does the Small Business plugin's inbox-manager do with receipts, shipping notices and all the automated stuff? I really don't want to scroll through forty of them every morning.**

Those go to the "Handled" bucket, which covers receipts, newsletters, shipping notices, calendar invites already accepted, platform notifications and automated reports. The inbox-manager skill in Anthropic's Small Business plugin tells Claude to report this bucket as a count with categories on a single line, and never as a list. Its sample line reads: "41 handled — 22 receipts, 9 newsletters, 6 shipping, 4 platform notices." If you want a closer look, you can ask to see any category.